**Designing a table for course progress**

Before importing staff course progress into a warehouse, an analyst named Owen has to decide on the columns. The Claude API's List Academy Enrollments endpoint, `GET /v1/organizations/academy/enrollments`, returns a `data` array of `AcademyEnrollment` objects, each describing one member's progress in one Claude Academy course. Every object has nine fields. The `type` is `"academy_enrollment"`, and `id` is a tagged ID with the `acen_` prefix.

```json
{
  "id": "acen_01HXYZABCDEFGH",
  "actor": {
    "email_address": "user@example.com",
    "type": "user_actor",
    "user_id": "user_01WxYzAbCdEfGhJkMnPqRsTu"
  },
  "badge_issued_at": "2026-12-08T18:04:10Z",
  "course_id": "acco_tk9do23ky8ac",
  "course_title": "Claude Code 101",
  "created_at": "2026-12-03T16:20:00Z",
  "status": { "type": "enrolled" },
  "type": "academy_enrollment",
  "updated_at": "2026-12-08T18:04:10Z"
}
```

Because `actor` and `status` are nested objects, Owen flattens them into columns. The endpoint accepts an Admin API key with the `read:academy` scope and serves Claude Enterprise organizations only, not Claude Platform (Claude Console) organizations or those with HIPAA readiness enabled.